The Compliance API Activity Feed retains activities for 6 years, and deleting an organization does not remove its Security posture attestation activities. Those activities record people attesting to security controls on the claude.ai Security posture page, along with changes to and clearing of their attestations. Deletion does affect access: keys that belong to the organization itself stop working once it is deleted. The records persist while that organization's own credentials no longer function.